**A 500-line report costs 500 to 1,000 extra input tokens**

Delivering a 500-line dependency audit to Claude some minutes after the call started adds between 500 and 1,000 tokens on top of the report's own text. A 10-line summary of the same audit would add 10 to 20. The Claude Messages API inserts one or two tokens per line of the application's output and counts them as input tokens. This per-line charge applies to late results, the follow-up `tool_result` blocks that async tools use to send output for a call already marked as running.